A developer at a travel booking site is writing a nightly job that reports who belongs to the company's Claude organization. She assumes there is exactly one special secret for this and asks the team chat who holds it.

The Admin API, Claude Platform's interface for managing members, workspaces, invites, and API keys from code, accepts any of three credentials:

1. A Console Admin API key, which starts with `sk-ant-admin...`.
2. An access token carrying the `org:admin` scope.
3. A personal key or service account key scoped to the organization, which has the permissions of its linked account.

The keys go in either the `x-api-key` header or the `authorization: Bearer` header, while the token goes in `authorization: Bearer`. Her choice depends on the endpoints she calls. The service-account, federation-issuer, and federation-rule endpoints accept only the `org:admin` token, and by default so do sensitive actions in a Claude Console organization, such as inviting a member.